`maxTokens` is a required number in the params of the Model Context Protocol (MCP) `sampling/createMessage` request, which a server uses to have the client sample an LLM. It gives the requested maximum number of tokens to sample, and its purpose is to prevent runaway completions. The client MAY choose to sample fewer tokens than this maximum. Sampling as a whole is deprecated as of protocol version 2026-07-28 (SEP-2577).

```json
"maxTokens": 100
```